**`output_config.effort` and thinking costs on Claude Sonnet 5.6**

`output_config.effort` is the API parameter with which a developer chooses an effort level for a request. It matters for billing on Claude Sonnet 5.6 because thinking, the reasoning that the model does before it answers, is always on and is billed as output tokens. Anthropic's changelog entry of December 21, 2026 advises developers who want to use fewer tokens to choose a lower effort level through this parameter.